Zero Data Retention (ZDR) works differently across Claude Opus models. Claude Opus 5 is compatible with ZDR. Claude Opus 5.6, by contrast, requires 30-day data retention by default. There is an exception for eligible enterprises, which can use Opus 5.6 with ZDR in two cases: for their own internal use, and for products whose users can't prompt Claude.